**What exactly is `Anthropic::MessageParam` in version 2 of the Ruby SDK?**

*I'm new to the Claude API and see several similar class names.*

It is a union, meaning a message is one of several classes. In Claude's Ruby SDK v2, which uses API version `2026-10-21`, the union has one class per role: `Anthropic::UserMessageParam`, `Anthropic::AssistantMessageParam`, and `Anthropic::SystemMessageParam`. The beta type, `Anthropic::Beta::BetaMessageParam`, follows the same pattern as a union of its own three classes.

Plain hashes are unaffected by this change, so a message written like this stays the same in v2:

```ruby
{role: :user, content: "Hello, Claude"}
```